Chaining several sales skills together should not remove the checkpoints each one already has. For that reason, when a web-native market read feeds `lead-finder` (the list), which feeds `outreach-composer` (the copy), which feeds `crm-autopilot` (the record), the owner approves every handoff and each skill's own approval gates stay exactly as strict as before. This four-step arrangement is how the grow-pipeline skill in Anthropic's Small Business plugin is built.